**`skills/get` as the recovery path for stale digests**

`skills/get` returns the current entry for one skill, and SEP-2640 (MCP Skills Extension proposal, created 2026-04-23, Final) names it as the way to recover when a file's digest has gone stale. `skills/list`, which refreshes the catalog, is the alternative.

```json
{
  "jsonrpc": "2.0",
  "id": 5,
  "method": "skills/get",
  "params": {
    "uri": "skill://pdf-processing/SKILL.md"
  }
}
```

The host then proceeds from the current `resources` set, the list of the skill's files with their digests. That set differs from the old one, so any content-bound approval, meaning a user approval tied to the earlier set, is revoked.